**Extensions: Install from VSIX** is the Command Palette command that installs the Claude Code VS Code extension from a downloaded `.vsix` file. Use it when the Claude Code extension isn't listed in your editor's extension search. The file comes from Open VSX at https://open-vsx.org/extension/Anthropic/claude-code, and you need to download the one for your platform before running the command.